Communication between Anthropic's example ESP32 desk pet and the Claude desktop app involves a Nordic UART service, a wire protocol with JSON to parse, and a receiver for folders pushed to the device. The claude-desktop-buddy firmware gives each of these a file. The Nordic UART service, whose TX/RX is line-buffered, is in `src/ble_bridge.cpp`. The wire protocol and JSON parsing belong to `src/data.h`, and the folder push receiver is `src/xfer.h`.

```
src/
  ble_bridge.cpp
  data.h
  xfer.h
```